**Q: I've worked with generative video for a while. Does Runway expect its agent to gain anything as the underlying video and image models improve?**

It does. Runway expects Runway Agent, which uses Claude to direct 60+ media models, to get better with every advance in media models, including the ones Runway builds. Anthropic's case study names two directions. With faster models, Runway expects the agent to become more of a live collaborator that creates a shot in seconds, letting users try an idea and change direction on the spot. With models that hold the same character, product or style across every shot, it expects the agent to take on bigger work. Both are Runway's expectations, not measured results.